# Briefing: the data-context-extractor skill's SQL dialect reference

**What it is.** `references/sql-dialects.md` is a reference file of the data-context-extractor skill, which lives in the data plugin of Anthropic's knowledge-work-plugins repository on GitHub. It holds syntax notes for BigQuery, Snowflake, PostgreSQL/Redshift, Databricks/Spark SQL and MySQL. Its instruction to Claude is to choose the notes that match the user's data warehouse and include them in the skills that Claude generates.

**What carries over.** A closing table compares four dialects, BigQuery, Snowflake, PostgreSQL and Databricks, and leaves MySQL out. Four operations look the same in all of them: string concatenation with `CONCAT()` or `||`, `COALESCE()`, `CASE WHEN`, and `COUNT(DISTINCT x)`. PostgreSQL departs from the others on two rows. It writes `CURRENT_DATE` without parentheses where BigQuery, Snowflake and Databricks write `CURRENT_DATE()`, and it uses `NOW()` where they use `CURRENT_TIMESTAMP()`.

**How time zones are handled.** Times in BigQuery are in UTC by default, and the dialect provides `TIMESTAMP_TRUNC()`. Snowflake makes the distinction with two types: `TIMESTAMP_TZ` carries a timezone and `TIMESTAMP_NTZ` does not. For timezone conversion, MySQL calls `CONVERT_TZ()` and PostgreSQL/Redshift adds `AT TIME ZONE 'UTC'`.

**What is particular to one dialect.** The Databricks notes list two Delta features, the `DESCRIBE HISTORY` command and time travel written with `VERSION AS OF`. The PostgreSQL/Redshift notes point to a native BOOLEAN type whose values are `TRUE` and `FALSE`. The BigQuery notes say that most functions ignore NULLs in aggregations and recommend `IFNULL()` or `COALESCE()`.